**Reading two functions: `next_step` and `update_tasks`**

In Claude Managed Agents, a custom tool is executed by the client. Anthropic's Python reference loop (beta sessions API, Python 3.11 or later, `anthropic` 2.19.0 or later) picks the work for each call here:

```python
def next_step(call):
    state = states.get(call.id, call.evaluated_permission)
    if state == "ask":
        return confirm
    if call.type != "agent.custom_tool_use" or state in ("deny", "closed"):
        return None
    if state == "allow":
        return run
    raise RuntimeError(f"Not running {call.id}: its permission is {state}")


def update_tasks(group) -> None:
    steps = {(next_step(call), call.id): call for call in calls.values()}
    for key in tasks.keys() - steps.keys():
        tasks.pop(key).cancel()
    for (step, call_id), call in steps.items():
        if step and (step, call_id) not in tasks:
            tasks[step, call_id] = group.create_task(step(call))
```

`calls` holds tool-use events, `states` holds recorded decisions, `confirm` asks the user and sends `user.tool_confirmation` with `tool_use_id`, and `run` executes the tool.

The order of the tests matters. The `ask` test precedes the type test, so `agent.tool_use`, `agent.mcp_tool_use` and `agent.custom_tool_use` calls are all confirmed alike. Past that line, only custom calls can produce work. One that arrives with `evaluated_permission` set to `allow` goes straight to `run` with no prompt, a denied or closed one yields nothing, and an unfamiliar value raises before the tool is touched.

Each task's key pairs the step with the call ID. A processed `allow` for a custom call makes `(confirm, id)` disappear from `steps`, which cancels the prompt, and makes `(run, id)` appear, which starts the tool. Decisions are written with `states.setdefault(event.tool_use_id, event.result)`, so later confirmations change nothing.

The first decision counts whoever sent it. A script that can use an API key, a Claude API access token or a self-hosted worker's cloud credentials can approve its own call, so keep those out of its reach.